`close-management` is a skill in the finance plugin of Anthropic's knowledge-work-plugins GitHub repository, stored at `finance/skills/close-management/SKILL.md`. It manages the month-end close process through task sequencing, dependencies and status tracking. Its description names four uses: planning the close calendar, tracking close progress, identifying blockers and sequencing close activities by day. The frontmatter, the metadata block at the top of the file, sets `user-invocable` to false:

```yaml
---
name: close-management
description: Manage the month-end close process with task sequencing, dependencies, and status tracking. Use when planning the close calendar, tracking close progress, identifying blockers, or sequencing close activities by day.
user-invocable: false
---
```